The one IT administrator at a small foundry has no time for meetings and wants a single document telling her exactly which report to schedule. When the custom-connector skill in Anthropic's Claude for Manufacturing plugin settles on Tier 7, the scheduled export at the bottom of its seven-tier access ladder, it writes an export specification meant to be handed to the customer's IT department as-is. The specification gives the exact fields with types and units, the format, the encoding, the naming convention, the landing path, the cadence, and what to do about late or corrected records. The standard is that no follow-up call is needed to fill in something the skill should already have asked. Each specification also ends with how the export fails, how that is detected, and who owns it as a role.